Desktop Commander, an extension on the Claude marketplace, exposes nine tools for files and directories on the local machine. They are `read_file`, `read_multiple_files`, `write_file`, `write_pdf`, `create_directory`, `list_directory`, `move_file`, `get_file_info` and `edit_block`. Together they cover reading one or several files, writing files including PDFs, making and listing directories, moving files, inspecting file information and editing a block of a file.